**Worked example: sorting a platform's offerings before creating Claude user profiles**

A software company resells access to the Claude API in four ways and wants to know where user profiles apply. A user profile lets Anthropic attribute requests to a single end customer, a person or company using Claude through the platform.

*Offering A: a promptable product with zero data retention (ZDR).* On certain models, the company needs ZDR terms before it can offer this, and end customers who get ZDR on certain models must have user profiles. The company asks its Anthropic account team whether its models are affected and what the setup date is. If they are, it classifies the offering first, because the classification fixes the number of user profiles required. The same first step would apply to an offering with Enterprise Frontier Safeguards.

*Offering B: the same product with standard data retention.* ZDR terms are unnecessary here, whichever model is offered. User profiles are required for these customers if Anthropic has told the company that its platform must use them.

*Offering C: a feature whose end users cannot direct or prompt the model.* End users are the people outside the company who use its product or service. The company creates no user profiles for now and consults its account team first.

*Offering D: customers using the Cyber Verification Program through the platform.* Use of an Anthropic program makes user profiles required.

A company with no account team would take its open questions to Anthropic support.